**`evaluated_permission` `ask` on a custom tool: three gates**

`ask` on an `agent.custom_tool_use` event means that the call needs approval. The Python reference client for Claude Managed Agents with async tools tests two conditions when the server echoes the confirmation:

```python
call = asked.pop(event.tool_use_id, None)
if call and event.result == "allow" and call.id not in closed:
    threading.Thread(target=run, args=(call,)).start()
```

Here `closed` holds the calls that already have results. The third test, inside `run`, requires the ID to be in `approved`, the calls this client allowed:

```python
if call.evaluated_permission == "ask" and call.id not in approved:
    raise PermissionError("this client didn't approve the call")
```

That exception is sent back as an error result, and the tool stays unexecuted.